An administrator at a language school hands over a new Claude credential for the Java homework-feedback service and mentions that it belongs to a service account and covers the whole organization. The developer intends to drop it into `ANTHROPIC_API_KEY` and change nothing else.

One more step applies to that kind of key. When the API key used with the Anthropic Java SDK is a personal key or a service account key scoped to the organization, the request has to identify a workspace. The workspace ID goes in the `anthropic-workspace-id` request header.

Creating the client looks the same as before:

```java
AnthropicClient client = AnthropicOkHttpClient.fromEnv();
```

Requests to the Claude API made with the organization-scoped key then carry `anthropic-workspace-id` with the workspace's ID as its value. The Java SDK has a per-request option for this, described under "Select a workspace" on Anthropic's Developer API keys page.